A contractor inherits a hotel-booking tool server and must list which tools use the older way of asking guests follow-up questions. He needs to know what that older code looks like.

Model Context Protocol (MCP) proposal SEP-2322, Multi Round-Trip Requests (created 2026-02-03, status Final), illustrates the legacy in-line form of elicitation, meaning a server's request for more information from the user, in Python-style pseudocode:

```python
def my_tool():
  do_work()
  await elicit_more_info()
  do_more_work()
  return tool_result
```

The sign to look for is the `await` in the middle. One process does some work, waits there for the client's answer, then finishes and returns the result on the original SSE stream. The pattern works only for single-process servers or ones with sticky routing, and SDKs that keep it SHOULD mark it legacy or deprecated. The current MCP specification takes precedence over this accepted proposal.